At 2 a.m., an on-call security analyst named Tomasz sees an unknown login on the machine that his company's Claude Code runners send their sessions through. He wants to stop the damage but isn't sure what to turn off first.

The machine hosts a self-hosted Agent Proxy, and cutting off an exposed proxy has a set order. Tomasz first follows the steps for a suspected compromise for each environment secret, with one change: he waits to start new runners. Then he revokes the Agent Proxy key, which is done in **Organization settings > Cloud environments**. Next, he shuts down the old proxy and removes its cloud identity's access.

New runners start only at the end of the recovery, after credentials are rotated and a new proxy is set up.